A pathology resident named Tomás is preparing a journal club talk and has been looking at tissue slides from the TCGA database. He wishes he could ask questions of those slides instead of only viewing them one by one.

The Owkin connector for Claude, listed on the Claude marketplace, is aimed at this need. It currently powers an agent named HistoPLUS. Owkin's listing states that HistoPLUS transforms H&E slides from the TCGA database into granular, queryable insights.

Two limits in that statement matter for Tomás. The input named is H&E slides, and the database named is TCGA, which matches the material he is studying. The listing also says "currently," so HistoPLUS is what the connector powers at the time of the listing. To try it, he would choose "Add to Claude" on the Owkin listing page.